While building a mock server for tests, Léa needs a realistic reply for the call that retires a workspace. Her teammate's stub squeezes all the geography settings into a single string, and she suspects the real shape differs.

She is right. The Claude API's Archive Workspace endpoint (beta organization API, `POST /v1/organizations/workspaces/{workspace_id}/archive`) returns a `BetaWorkspace` object, and its `data_residency` field is a nested object. In the example response it has three keys: `allowed_inference_geos` is `"unrestricted"`, `default_inference_geo` is `"global"`, and `workspace_geo` is `"us"`.

```json
"data_residency": {
  "allowed_inference_geos": "unrestricted",
  "default_inference_geo": "global",
  "workspace_geo": "us"
}
```

Léa swaps the single string for this object in her fixture. The three values are those of the example workspace, which makes them suitable as sample data for her tests.